**Q: Some of my QuickBooks rows say "bank feed" in a note field and others have no memo at all. I'm guessing neither one means something is wrong?**

Your guess is right. According to the QuickBooks reference of the month-end-prep skill in Anthropic's small-business plugin (anthropics/knowledge-work-plugins), neither is a signal of a problem on its own. The two patterns point to how an entry got into the books: bank-feed transactions have `PrivateNote` set to "bank feed" or similar, while manual entries often lack a memo.

The distinction still has a use at month end. The reference says that it helps explain why a transaction might lack a receipt.